`until_done()` in Python and `await runner` in TypeScript occupy the same position in the streaming pattern for Claude's beta tool runner, the SDK helper that executes tools automatically. Both come after the outer loop that goes through each turn's stream. Python calls a method on the runner, whereas TypeScript awaits the runner object itself.

```python
print(runner.until_done())
```

```typescript
console.log(await runner);
```